Customer 360 is a skill in the Intercom plugin for Claude Code that builds a full customer profile. It aggregates contact info, conversation history, key themes and outstanding items into a single view. The user invokes it with `/intercom:customer-360` followed by an email address, as in the sample from the plugin's listing:

```
/intercom:customer-360 jane@example.com
```